Calls through a Claude Enterprise MCP tunnel keep failing until replacement when the leak check shows that your own certificate authority (CA) has been revoked. Provided nothing unknown appeared among the certificates and tokens, the order of work is fixed. New connect tokens go out first if a connect token was the one that leaked. After that, the engineer works through the steps titled "If the CA was revoked".